**Q: Why does it matter whether I tell Claude we use Snowflake and Salesforce when customizing a plugin? And what if I name something we haven't hooked up yet?**

The skills in Anthropic's pre-built Claude plugins refer to tools generically, as "the CRM" or "the data warehouse." Naming your actual tools during the customize session maps each skill to the right connector, the link between Claude and that tool. With those names in place, `/variance-analysis` queries Snowflake and `/call-prep` reads from Salesforce without asking.

You can name a tool whose connector isn't enabled yet. Claude lists that connector for you to connect later, so remember to go back and enable it.